Claude Tag has its own account in a channel, and team members write to it there as they would to a teammate. It can also use the tools that the team has connected in that channel. Together these let a person hand Claude Tag a real job in the channel, of the kind they would otherwise do themselves or pass to a colleague.